**Two things that shape how a case appears in the report**

The report for an eval hill-climbing loop on a Claude-powered app (`/claude-api hillclimb`) shows each case's prompt, so a runner should save the whole text and not an excerpt. Grouping depends on label order: the first label in a case's list is the primary key. Both values sit on the case's row in `results.jsonl`, the per-case results file, with the text in `prompt` and the ordered labels in `tags`, such as `["topic-a", "hard"]`.